An internal admin panel at a design agency shows Claude models five at a time. Its "Next" button works, but for "Back" the front-end developer, Léa, has been caching every earlier screen in browser memory.

She can drop the cache, because the Claude API's List Models endpoint (beta, `GET /v1/models`) pages backward too. The response carries `first_id`, the first ID in the `data` list of models. Sent as the `before_id` query parameter, it returns the page of results immediately before that model.

When "Back" is clicked, the panel takes `first_id` from the page currently on screen, confirms that it is not null (the field is a string or null), and requests:

```bash
curl "https://api.anthropic.com/v1/models?limit=5&before_id=$FIRST_ID" \
    -H 'anthropic-version: 2026-10-21' \
    -H "Authorization: Bearer $ANTHROPIC_API_KEY"
```

`$FIRST_ID` holds that value, and `limit` sets the page size, from 1 to 1000.